Up to ten specific people can be targeted in one Compliance API List chats request for a Claude Enterprise organization, as in a legal hold that names its custodians. Their IDs come from List organization users. Such a query can page in both directions with `after_id` and `before_id` and can filter by `project_ids[]`. Its order is fixed to `created_at`, so asking for `order_by=updated_at` produces a 400 error. The parameter that carries the 1–10 IDs is `user_ids[]`.